**`ttlMs` and `listChanged` together or apart**

`ttlMs` (a time-to-live in milliseconds) and `listChanged: true` (the capability by which a server advertises change notifications) are complementary in the Model Context Protocol (MCP) proposal SEP-2549 (created 2026-04-09, Final). A server MAY provide `ttlMs` without advertising `listChanged: true`, in which case the client relies entirely on the TTL. A server MAY also do both. The TTL then lets the client avoid unnecessary refetches between notifications, and each notification acts as an immediate invalidation signal. The current MCP specification is authoritative over the finalized SEP.